**Q: Some of our Macs sat on a Claude Desktop update without restarting, and the keychain was locked on them. Is that connected?**

It can be. From Claude Desktop v5.11492.0 (2026-11-12), the update restart on macOS also waited while the keychain was locked, for up to 72 hours. This applied when no number was set in the managed configuration keys `autoUpdaterEnforcementHours` and `installedUpdateEnforcementHours`.

With a number set, a locked keychain did not delay the restart. Check whether your configuration gives those keys a number of hours: if it does, the keychain is not the cause of the wait. The change was described for macOS only.